**Apps gateway admin**

"Apps gateway admin" was added to the user menu in Claude Desktop v4.23118.0 (2026-11-05) for third-party deployments. It gave the spend admins of a Claude apps gateway a place to set spend limits and pooled budgets, view spend, and export both spend by group and the log of spend limit changes. The item appeared where people use the gateway's own sign-in and `bootstrapUrl` is on the gateway's address.